**Is a zero data retention confirmation from AWS account-wide?**

*Good news from AWS last month: zero data retention is on for Claude Opus 5.6 in Bedrock, so we skipped the S3 bucket. A colleague now wants to try a second model and says we're already covered. True?*

Don't take that for granted. AWS confirmed zero data retention for Claude Opus 5.6, and that is the model for which you can go without a bucket. For Enterprise Frontier Safeguards (EFS) on Amazon Bedrock, you shouldn't assume that the same holds for a different model. Have your colleague ask AWS about the second model before using it without a bucket. The general rule for this beta is that EFS is live only after you connect your own Amazon S3 bucket.